A tabletop game narrator gives one-line replies to dice rolls but long streamed passages when players enter a new region. Its developer has read that a server-held conversation locks certain settings, and is about to restart the conversation whenever the reply length needs to change.

No restart is needed. In the Claude API's message threads (beta, header `message-threads-2026-08-12`), a create request stores the conversation and continue requests add turns. The free fields can differ on each turn: `max_tokens`, `stop_sequences`, `stream`, `metadata` and `service_tier`, plus other fields for which the feature names no rule.

The narrator can therefore send a small `max_tokens` without streaming for a dice roll, then raise it and turn on `stream` for the next scene, all in one thread. Fixed fields such as `model` and `thinking` must keep their original values, and `system` and `tools` go on the create request only.